**The `ant` CLI**

`ant` is Anthropic's command-line interface for the Claude API. An install script hosted on platform.claude.com sets it up. Its `ant messages create` command sends a message to Claude, with `--model` for the model ID, `--max-tokens` for the token limit and `--message` for the role and content.

```bash
curl -fsSL https://platform.claude.com/install/ant.sh | sh

ant messages create \
  --model claude-opus-5-6 \
  --max-tokens 1024 \
  --message '{role: user, content: "Hello, Claude"}'
```